A solo field marketer has a holiday booked and worries that the weekly sales update depends on her being at her desk, and that nobody could later check what went out. Adam Ward's Claude Code digest at Anthropic addresses both points, as he described on August 24, 2026. Each Monday's send is archived in full, so he can pull up exactly what any seller received on any date. Managers see their whole team's recommendations in a single roll-up. On oversight, Ward said he still reads what goes out, though the system no longer waits for his approval. When he went on holiday a few weeks before the article, the Monday send went off on its own, without a hitch. This followed a 10-person pilot and a set of content rules drawn from feedback.